`--configure-git` makes the Claude Code self-hosted runner prepare git when it starts. It does four things: writes a global git identity, enables Anthropic commit signing, turns on git push negotiation, and installs commit hooks that append a `Co-authored-by:` trailer. The push negotiation part requires Claude Code v2.1.257 or later. The option is off by default, and its environment variable form is:

```bash
SELF_HOSTED_RUNNER_CONFIGURE_GIT=1
```

The runner belongs to self-hosted environments, where cloud sessions execute on your hosts; Team and Enterprise plans have them in public beta.